Hana, a hobbyist learning creative coding, wonders how large the drawing area is in Claude's generative sketches and whether the result has to move. Anthropic's algorithmic-art skill, in the anthropics/skills repository, gives Claude the standard p5.js structure for canvas setup:

```javascript
function setup() {
  createCanvas(1200, 1200);
  // Initialize your system
}

function draw() {
  // Your generative algorithm
  // Can be static (noLoop) or animated
}
```

The `setup()` function calls `createCanvas(1200, 1200)`, making a square canvas, and is where the system gets initialized. The `draw()` function holds the generative algorithm itself. Motion is optional under the skill: a piece can be static, using `noLoop`, or it can be animated. What goes inside the two functions is meant to come from the algorithmic philosophy, the manifesto the skill has Claude write before coding.